You need evidence that another install serves traffic before shutting down one cluster or host of a Claude Enterprise MCP tunnel, unless calls are already failing on all installs. Have an organization member sign in to the connector in claude.ai with **Connect** and then ask Claude for a call to one of its tools. Keep repeating that call until an install that is staying logs status `200` or `202` on a `request completed` line from `mcp-proxy`.